Ravi's Ruby program feeds very long meeting transcripts to Claude and branches on the reason each response ended. Some of the longest jobs drop into his catch-all branch, and he wants a dedicated path for responses that ran out of room in the model's context window, the amount of text a model can work with at once.

A stop reason is the value that reports why a response ended. Version 1.58.0 of the Anthropic Ruby SDK, released on 2026-07-23, added a new one for this case: `model_context_window_exceeded`.

Ravi should upgrade to 1.58.0 or later and add a branch for that exact value, spelled in lowercase with underscores. His program can then treat an exceeded context window separately from the other stop reasons, for example by splitting the transcript into smaller parts.